**Q: Can I count a remote session as untagged whenever the Compliance API gives me an empty `tags`?**

Not reliably. In List remote sessions (`GET /v1/compliance/apps/sessions/remote`), `tags` is a map of the tags set on the session itself, where each tag key's text points to its value's text. It is empty when the session has no tags, but also in other cases:

- The map is empty while the session is in a project.
- It is empty when the session's tags aren't served.
- It can be empty for a session stored under a customer-managed key.
- It can be empty if the organization's data is kept for a limited time.

An empty map therefore tells you that no tags were returned, which is weaker than proof that none were set.